**`invocation_count` in Get Plugin Usage**

`invocation_count` is a numeric field on each row of the Claude API's Get Plugin Usage response (`/v1/organizations/analytics/plugins`). It gives the number of plugin invocations on the requested day. This sets it apart from `install_count` and `distinct_user_count` on the same row, which both count distinct users. The field is also one of the values that the endpoint's `order_by` parameter supports, together with `plugin_name`, `distinct_user_count` and `install_count`.